**The old Claude workspace key lived in our staging workspace. One workspace or the whole organization for its replacement?**

Scope the new personal or service account key to staging, the same workspace as the old key. The exception is an integration that needs more than one workspace, which calls for a key scoped to the organization. The two scopes behave differently. A key scoped to one workspace works only there, and its requests can omit the `anthropic-workspace-id` header. It also stops working if its owner loses access to that workspace or the workspace is archived. A key scoped to the organization works in several workspaces, and every Claude API request made with it has to name one in that header.